**One tidy group became a dozen**

Fatima's dashboard compared Claude Code spending on official add-ons against a single "third-party" group. After an upgrade, individual vendor names began appearing and her comparison broke.

She groups by `plugin.name` on Claude Code's OpenTelemetry cost counter, `claude_code.cost.usage`. It names the plugin that provides the active skill or subagent, or the plugin whose `$.model` call made the request, and is absent for other requests. Official-marketplace plugin names appear verbatim, while third-party names can be replaced with `"third-party"`.

From v2.1.348, names of third-party plugins and their skills can appear verbatim in `plugin.name` and `skill.name` when `OTEL_LOG_TOOL_DETAILS` is unset. Leaving the variable unset is thus different from setting it to zero. To hide third-party names in both attributes, Fatima sets it explicitly:

```bash
export OTEL_LOG_TOOL_DETAILS=0
```